Semantic feedback on code quality, identified anti-patterns and warnings about possible security flaws, posted as comments in a pull request and in a team's Git workflows, are what one Claude-based review tool produces. To generate them it draws on Claude's context window to take in diffs, file relationships and architectural patterns across the pull request. The tool is Bito's AI Code Review Agent.